Something looks wrong in Omar's test output. His company sells Claude API access to robotics labs through its own gateway, yet each lab he registers with Anthropic comes back labeled as if it were using an app.

The label is `access_type`, a field on a Claude Platform user profile (the record for one end customer, created with `POST /v1/user_profiles`). Omar left it out, and an omitted `access_type` is set to `application`, the value for an end customer who uses your product. A company that buys API access from you, for example through a gateway, needs `passthrough`. That value is not the default, so the request has to include it. In the Python SDK:

```python
client = anthropic.Anthropic()

profile = client.user_profiles.create(
    access_type="passthrough",
    external_user_details={"reference_id": "lab-0092", "country": "US"},
)
```

If Omar's company later ships its own product, customers who use it get `application`, and the field can be left out.